**Q: I've facilitated an MCP interest group before. What's extra if I lead a working group?**

Beyond the meeting, agenda, notes, documentation and membership duties that all Leads and Facilitators share, a Model Context Protocol (MCP) working group Lead has to:

- drive the group's proposals through the Specification Enhancement Proposal (SEP) process until they are resolved
- escalate blocked decisions to Core Maintainers, with clear context
- keep the group's roadmap, meaning the Active Work Items in its charter, current and feed it into the project roadmap
- check the group's general direction regularly with one or more Core Maintainers
- post a quarterly update

The Lead also triages SEPs in the group's scope and closes those that do not fit the roadmap, with written rationale on the pull request.